**New to the Claude Agent SDK here. Can I just call `query()` with the prompt `/compact` on its own to tidy things up?**

Not usefully. A fresh one-shot `query()` call begins with empty context, and `/compact` works by summarizing older messages, so it has no history to act on.

Send `/compact` in a session that already has prior turns. Streaming input mode, where you send multiple prompts over a single connection, is one such setting, and resuming an earlier session is another. You can also run one query to build history and then continue it, with `continue: true` in TypeScript or `continue_conversation=True` in Python. The session still needs enough prior messages to summarize. You'll know compaction ran when a system message with subtype `compact_boundary` arrives.